**Frequently asked questions: getting started with risk detection**

These answers cover risk detection in self-hosted Claude Managed Agents, a feature that reviews agents you choose and reports the risks that its checks find.

**How does an organization get self-hosted Claude Managed Agents in the first place?**
Contact your Anthropic account team to request access. Risk detection itself is then turned on in the console on your own server.

**Does every server release offer risk detection?**
You need a release that includes it. If yours doesn't, upgrade the server to one that does.

**Can any signed-in user enable it?**
No. The `admin` role is a prerequisite.

**Which model has to be reachable?**
Claude Haiku 5.5. The server's inference credential must be able to call the model ID `claude-haiku-5-5` at your inference provider.

**What exactly do I click?**
There are three steps:

1. Select **Risk detection** in the console and click **Turn on risk detection**.
2. Clear the checkbox of each agent that should be excluded.
3. Click **Turn on for all agents**.

**I want to exclude one agent. When do I do that?**
In step 2, before the final click. The button in step 3 starts the first check.

**Can I finish the steps now and run the first check next week?**
No. The first check begins as soon as step 3 is done. It sends the content of recent sessions to your inference provider, and you are billed for those calls, so complete the steps only when you are ready for both.